**Q: I'm budgeting for Claude Security. What's the platform fee, and am I right that only the scans themselves are metered?**

There is no additional platform fee. Claude Security, available in beta on Enterprise plans, is charged at direct token cost only.

The second assumption needs correcting, since scans are only part of the billed usage. Other work that Claude Security does in a project counts too: writing the threat model (the project's record of how your code is deployed, who can reach it, and which risks you've accepted), the project chat with Claude, and checking fixes. When you estimate spend, include those activities alongside the scans. A conversation in the project chat about why a finding is wrong, for example, is part of usage.